**Q: A teammate insists you need an enterprise contract before Anthropic will take payment for the Claude API. We're three people with a company credit card. True?**

That's mistaken. Standard Claude API accounts can pay with major credit cards, so a small team can pay without an enterprise arrangement. Go to the Billing page in the Claude Console, `platform.claude.com/spending/billing`, to manage your payment methods and to buy credits. The smallest purchase is $5 USD, and payments are made in USD. Your teammate may be thinking of invoicing, which is one of the options that enterprise customers can arrange along with other payment methods.